The `/brand-voice:generate-guidelines` command, part of Tribe AI's Brand Voice plugin for Claude Cowork, directs Claude to follow the instructions of the plugin's guideline-generation skill. The first of those steps is to identify and classify all available sources, which may be a discovery report (the output of `/brand-voice:discover-brand`), documents or transcripts. The second is to delegate to the document-analysis and conversation-analysis agents as needed.